Femi, an automation engineer, uses the Claude Code desktop app on his workstation and also runs Claude Code through the Agent SDK and in non-interactive mode (`-p`). He wanted plugin changes applied in those places without restarting, and assumed the trick was limited to the interactive terminal.

With Claude Code v2.1.260 or later, `/reload-plugins` is also available in non-interactive mode, the Agent SDK, and the desktop app. The command reloads all active plugins to apply pending changes.

```
/reload-plugins
```

Two limits hold in those three environments. The command runs only on input typed directly into the session, and it doesn't apply changes to plugin MCP servers. When Femi altered a plugin's MCP server, he therefore couldn't count on `/reload-plugins` in the desktop app to bring that change in.